An organization data export in Claude is available only to the Primary Owner of a Team or Enterprise plan. The export contains two kinds of content: the organization's conversation data and the user data for the organization. No other role on a Team or Enterprise plan can run it, so an Owner who is not the Primary Owner does not have access to the organization-wide export.